**Test connection in the Claude Desktop configuration window**

**Test connection** is a button in the in-app configuration window that configures Claude Desktop for third-party inference. Clicking it sends a test request to the inference endpoint. There are two exceptions where it sends no such request: some credential kinds of the **Vertex AI** provider, and in-app Google sign-in for Claude Models on Google Cloud (Anthropic managed). With either of those, send a message to check the connection.